A property-management assistant on Claude Opus 4.8 usually accepts mid-conversation updates like "the office closes early today," yet now and then the same update is refused. The failures line up with moments when the agent is waiting on a maintenance-lookup result.

These updates are `system.message` events, which append system context to a Claude Managed Agents session. While a session is idle with `stop_reason: requires_action`, meaning it is blocked on a `user.custom_tool_result` or `user.tool_confirmation`, a `system.message` is accepted only when it trails a tool result event in the same request. Sent alone, or alongside a `user.message`, it is rejected until the pending tool events are resolved.

The developer can place the lookup's `user.custom_tool_result` first and the `system.message` after it in one request to `POST /v1/sessions/{id}/events`, or resolve the pending events and send the update afterward. Async tools loosen this rule: there it can also follow a `user.message`.